**Shell commands and web fetch in Chat and Cowork**

Shell commands in Chat and Cowork on Claude for Government run by default without an approval prompt, because they execute inside the sandbox virtual machine of Claude Desktop. One version exception exists: in Chat on Claude Desktop earlier than 2.110.0, every shell command prompts regardless. Web page fetches also run without a prompt in both Chat and Cowork, and each one is checked against the egress allowlist, the **Allowed network hosts** setting.